**Writing a streaming agent loop with message threads plus `fallbacks`. What should I check after each response, and in what order?**

On the Claude API (message threads are in beta), make two checks before reusing a response `id`:

1. Read `stop_reason`. For `"refusal"` or `"schema_enforcement_failed"`, don't continue, and follow the recovery for that stop reason.
2. Otherwise, search `usage.iterations` for a `fallback_message` entry. Since you stream, take it from the final `message_delta` event.

When the entry is absent, continue as usual once `message_stop` has arrived:

```json
"thread": {"type": "continue", "previous_message_id": "<previous id>"}
```

When the entry is present, a fallback model wrote the reply. The API didn't store that turn, so your next request must be a create request with the full conversation.